`forecaster` is the callable agent (a subagent the main agent can delegate to) that handles harder forecasts in the StockPilot workshop's `forecasting` skill. The main agent sends it three things: the SKU, the product flags and the horizon. It must not send the history rows. The `forecaster` has Bash access to the same `/mnt/user/data/` directory and computes over the full history in its own context, which keeps the 90 rows there instead of in the main agent's context.